**Where the authorization server returns the browser**

An OAuth authorization server that handles sign-in for a remote MCP server must be willing to send the user's browser back to the Claude add-in's callback address. This holds for every connector with a "Connect" button in Claude for Excel, PowerPoint, Word, or Outlook on a third-party platform, whether it is listed in `mcp_servers` or in the Enterprise Admin Console. The redirect URI to accept is:

```
https://pivot.claude.ai/auth/gateway-callback
```